# Troubleshooting MCP response streams and log messages (revision 2026-07-28)

These entries cover Model Context Protocol (MCP) behavior under specification revision 2026-07-28. All four trace back to SEP-2575. SSE refers to the Server-Sent Events stream on which the Streamable HTTP transport can deliver a response.

**The response stream broke and the client cannot resume it.** Revision 2026-07-28 took SSE resumability and message redelivery out of Streamable HTTP, including the `Last-Event-ID` header and SSE event IDs. The in-flight request is lost when its stream breaks. Retry by sending a new request that has a new request ID.

**The server stopped working after the client closed the stream.** On Streamable HTTP this is the specified outcome, because closing the SSE response stream cancels the request. A server MUST treat the disconnect as cancellation, and a `notifications/cancelled` message is neither required nor expected.

**No log messages arrive.** Check whether the request's `_meta` included `io.modelcontextprotocol/logLevel`. A server MUST NOT emit `notifications/message` for a request that lacks this field. Calling `logging/setLevel` does not help, since the revision removed that method along with `ping` and `notifications/roots/list_changed`. The level is chosen separately for each request.

**Progress or log notifications are missing from the `subscriptions/listen` stream.** That long-lived stream carries only the change notifications a client opted in to, from the types `toolsListChanged`, `promptsListChanged`, `resourcesListChanged` and `resourceSubscriptions`. The server acknowledges the opt-in and tags those notifications with `io.modelcontextprotocol/subscriptionId`. Request-scoped notifications, such as `notifications/progress` and `notifications/message`, still arrive on the response stream of the request they belong to.